**Waiting for a manager without holding the line open**

Viktor's purchasing agent, built on Claude Managed Agents, needs a manager's sign-off that can take hours. His server keeps a connection open the whole time, and each redeploy of his app breaks the wait.

The `session.status_idled` webhook pattern fits, because it enables human-in-the-loop workflows without long-lived connections. A webhook is a notification sent to his server's endpoint when an event occurs, so his app reacts to `session.status_idled` instead of listening continuously. The Claude Cookbook's "Managed Agents tutorial: production setup" (April 2026) demonstrates the pattern as part of an end-to-end production story. The same tutorial covers vault-backed MCP (Model Context Protocol) credentials, the `session.budget_reached` webhook, `inference_geo` pinning for data residency, and the resource lifecycle CRUD (create, read, update, delete) verbs.